**Long-time Claude Haiku 3.5 user here. My wrapper treats any unfamiliar `stop_reason` as a bug and raises. What should I add before pointing it at Claude Haiku 5.5?**

Add two values: `refusal` and `model_context_window_exceeded`. The `stop_reason` field of a Messages API response tells your code why the model stopped, and code migrating from Claude Haiku 3.5 or Claude Haiku 3 to Claude Haiku 5.5 needs to handle both of these. Without those cases, your wrapper would raise when one of them arrives. Check the `max_tokens` case too. On Claude Haiku 5.5, thinking counts toward the `max_tokens` limit, so a request with a small limit can stop with `stop_reason: "max_tokens"` before any text appears.